An on-call team has a folder of operational procedures that grows every month. The engineer who looks after it wants all of it published for Claude without writing a Terraform block per document.

The documentation for `anthropic_skill`, the Anthropic Terraform provider's (public beta) resource for a Claude skill, shows how. A skill is a directory of files with a `SKILL.md` at its root, and a new version contains only the declared files. A `dynamic "file"` block declares them all by looping over `fileset`:

```terraform
resource "anthropic_skill" "from_directory" {
  dynamic "file" {
    for_each = fileset(path.module, "runbooks/**")
    content {
      path   = file.value
      source = "${path.module}/${file.value}"
    }
  }
}
```

This publishes every file under `runbooks/`, using `file.value` as the path in the skill and uploading the matching file from disk. One condition applies: the directory's name must match the `name` in `runbooks/SKILL.md`.